The Garvan Institute of Medical Research, located in Sydney, has scientists who are working with Claude, Anthropic's AI model. Their work has two aims: to try to understand what causes disease, and to turn what they learn into new medicines. Anthropic describes this effort on its Claude Resources page in an item titled "How AI is being used in medical research."